**A mod that submitted its prompt or started its subagent twice**

A doubled prompt, command, or subagent from a Claude Code mod was the behavior of versions earlier than v2.1.292. In those versions, when Claude Code loaded the mod's module again and the fresh copy's `session.start` hook ran, its `$.prompt.submit`, `$.command.run`, or `$.agent.spawn` call executed once more. Later versions reuse the first result and write a line with `its session.start ran again in a fresh copy`. The version that marks the change is v2.1.292.